**Pre-launch test plan for an application built on Claude Managed Agents**

Run these checks before an agent goes in front of users. Each one targets a separate part of the platform.

**Test A: agent management.** Exercise every operation in the agent lifecycle on a throwaway agent. Create it, update it, call list-versions, and then archive it. Confirm that your deployment tooling handles all four operations.

**Test B: session states.** Sessions move through status transitions, and two of the states are idle and terminated. Write one case for each state. Then test your continuation logic against the platform's rules for resuming, so that the application does not treat the two states as interchangeable.

**Test C: outcomes.** If the application defines outcomes, review their success criteria, which are configurable, and any evaluation hooks in use. Try one task that should satisfy the criteria and one that should not.

**Test D: web restrictions.** For an agent that uses web search or fetch, submit the real `allowed_domains` or `blocked_domains` values and watch for validation errors, since these fields have rules. Next, test inside a live session. Two further controls apply there, namely `allowed_hosts` and the organization's web settings in the Console, so the domain lists alone do not describe the whole picture.

**Test E: webhooks.** Confirm that the endpoint is registered. Claude Managed Agents webhooks involve HMAC signature verification, so send the handler one request with a valid signature and one with an altered signature, and check that your code tells them apart.